Deals grouped as closed, pipeline and lost; cards for revenue closed and pipeline status; story summaries labeled with a desk and a read time; interactive charts built with Chart.js: these are elements a reader finds in the sample digest that Claude produces in Claude Academy's company newsletter use case. A lead story with key metrics and three tiers of headline opens the publication, and readers move among five sections named Briefing, Product, Customers, Company and Outlook. All of it arrives in one deliverable, an interactive HTML artifact.